**The repo definitely exists on GitHub, but the Claude Tag API says `repository_not_available`. What am I missing?**

Existing on GitHub isn't enough. An entry you add to a Bundle has to name something that Claude's GitHub App reaches in a GitHub organization connected in claude.ai. When it doesn't, the Claude Tag API (beta, for Claude Enterprise organizations only) returns status `400` with this message:

```text
an entry names nothing that Claude's GitHub App reaches in a GitHub organization connected in claude.ai; `details.repositories` lists each one
```

Look at `error.details.repositories`, which lists every entry that caused the refusal. Check each one against two things: the GitHub connection in claude.ai, and the installation of the GitHub App.